Eager to stop replay errors in a lab-inventory assistant on Claude Opus 5.5, a developer starts patching the request builder at random and can't tell whether anything improved.

The errors involve preserved thinking, where the Claude API requires replayed `thinking` blocks to match the `system` prompt, `tools` and earlier messages. A preserved-thinking migration begins by establishing three things: the scope, a quality bar and a baseline. They come from the request and the repository where those answer, and from the project's owner otherwise. All three go at the top of the report, and the baseline may be marked pending at first.

Scope is the named files or directories, or else every place that builds `system`, `tools` or `messages`, including compaction, resume, MCP connection and sub-agent transcripts. It also covers the platform, the model and each traffic class, since validation runs per class.